**The `safeguards` field after the built-in safety check ends**

The `safeguards` field carries session details, such as folder paths and a user name, to the LLM gateway and the model provider in each request that asks for the Auto mode review. After Claude Code's built-in safety check ends on February 16, 2027, and while Auto mode is allowed, Claude Desktop 19.9903.1 or later sends these requests from sessions in Auto mode and from Code sessions in **Plan** mode. Sessions in other permission modes, such as **Manual**, send them too when Claude can act in a browser or the preview pane.